**`404` on an inclusion proof request**

A `404` in response to an inclusion proof request for a newly served Access Transparency event has an ordinary explanation. The event reached you moments before the transparency log (beta) published a checkpoint, the signed statement committing to its entries, that covers the event's position. Such a checkpoint follows shortly, so wait briefly and retry. If the proof is still unavailable a day later, the event is an anomaly and should be escalated.